Marcus reviews developer tools before his engineering group adopts them. He knows that Claude Code can run shell commands inside a sandbox, and he raises a pointed question: could a command running in there tamper with the file that captures its own output, so that Claude reads back something else?

Claude Code 2.1.251 (August 28, 2026) addressed this case. It changed how Bash command output files are created and read back when commands run in the sandbox, so that a sandboxed command could not redirect or replace them. The change was described for Bash commands that run in the sandbox, and Marcus keeps his conclusion to that scope.

In his review he records 2.1.251 as the release that made the change, and he asks developers to confirm their installed version with `claude --version`.